You set no beta header yourself, yet a Claude API user profile comes back without `enforcement_status` or `enforcement_actions`, the fields for Anthropic's restrictions and bans. Check whether the call goes through a beta namespace, such as `ant beta:user-profiles` in the CLI or `client.beta.userProfiles` in TypeScript. Certain releases of that namespace attach a user profiles beta automatically, which hides both fields. Dropping the beta segment avoids it: `ant user-profiles` (CLI), `client.userProfiles` (TypeScript), `client.UserProfiles` (C#, Go), `client.userProfiles()` (Java), `$client->userProfiles` (PHP), `client.user_profiles()` (Rust), or `client.user_profiles` (Python).